**Telling a tool error from a normal Bash result**

Parsing code that handles the Claude API code execution tool has to separate two cases that share the outer block type `bash_code_execution_tool_result`. The inner `type` distinguishes them. A command that ran yields content typed `bash_code_execution_result`, while a tool-level failure yields content like this:

```json
"content": {
  "type": "bash_code_execution_tool_result_error",
  "error_code": "unavailable"
}
```

Here the tool was temporarily unavailable. The failure is reported inside the tool result block, and the value to branch on is `error_code` within `bash_code_execution_tool_result_error`.